**How to rein in long Claude replies without throwing away good answers**

These steps apply to a Claude API loop whose problem is reply length, where tokens are the thing to limit.

1. **Know the two token limits.** `max_tokens` is a stop: the API enforces it on one response. A task budget is a signal: the model watches it count down across the whole loop, and no component enforces it.

2. **Plan to use both.** The model cannot see `max_tokens` and so cannot shape its reply to fit; used alone, the stop ends the task with no answer. The budget has the opposite weakness. Being unenforced, it does not hold when a call stalls. Together they cover more than either does separately.

3. **Test candidate values against history.** Take recorded tasks and count how many a given value would have ended. Then count how many of those were answered right. For illustration, if a value would have cut off 30 logged tasks and 24 of them were correct, it sits inside the range that healthy tasks use.

4. **Set each limit above what healthy tasks need.** A task budget that is too tight can make the model stop early or scale the task down.

5. **Run the eval.** The eval is the scored set of test tasks, and it prices the limit. A visible countdown presses the model to finish, which can reduce quality, and each firing of the stop loses an answer. The same check is due for a call cap or a timeout.